A customer support agent for an online store holds long conversations with prompt caching on. The developer wants rarely used tools, such as one for warranty claims, to appear only when needed, but worries that bringing one in midway will throw away the cached prompt.

On the Claude API, `defer_loading: true` preserves the prompt cache. A deferred tool is left out of the initial system prompt and loaded when tool search returns a `tool_reference` for it. Tool search can do that during a conversation without invalidating an existing cache entry.

The developer sets `"defer_loading": true` on the warranty tool and puts the cache breakpoint on a non-deferred tool, such as the order lookup tool:

```json
"cache_control": { "type": "ephemeral" }
```

The warranty tool itself gets no breakpoint, because a tool with `defer_loading: true` can't also carry `cache_control`.